# Reaching a Mac simulator from a cloud project

An iOS simulator runs on the developer's Mac, but Claude does its work in the cloud by default when a task comes from Projects in Claude Code Desktop. To test an iOS app from a project, Claude has to work on the Mac instead, and the feature that allows this is Remote Control. You watch the test in the iOS Simulator pane, which is in public beta on macOS. Use Claude Desktop v19.28495.0 or newer; on a Team or Enterprise plan, the organization also needs Remote Control on.